A grant-writing assistant for nonprofits faces a wave of deadlines in late January 2027, and its config names `claude-opus-4-5`. The developer hopes the undated ID is exempt from any shutdown.

It is included. Claude Opus 4.5 (`claude-opus-4-5-20251101`) was deprecated on November 23, 2026, with a retirement date of January 22, 2027, and that retirement covers `claude-opus-4-5` as well. The date applies on the Claude API, Claude Platform on AWS and Claude Models on Google Cloud (Anthropic managed). On Microsoft Foundry, Azure subscriptions that sent requests to the model before January 22, 2027 have until February 22, 2027; other subscriptions follow January 22. Partner-operated platforms set their own dates.

The recommended move is to `claude-opus-5-6`, or to `claude-opus-5-5` for organizations that can't meet Claude Opus 5.6's data retention requirement.